**Collecting an agent's text from a Managed Agents stream in Python**

To build a transcript of what the agent wrote during a Claude Managed Agents session, gather `block.text` from each content block where `block.type == "text"`. Those blocks are found in `event.content`, and the events that carry them have the type `agent.message`.

```python
parts = []
with client.beta.sessions.events.stream(session_id=session.id) as stream:
    for event in stream:
        if event.type == "agent.message":
            parts.extend(b.text for b in event.content if b.type == "text")
        elif event.type == "session.status_idle" and event.stop_reason.type != "requires_action":
            break
        elif event.type == "session.status_terminated":
            break
```

The code uses the beta sessions namespace of the Anthropic Python SDK.